Ingrid recently became an Owner of her company's Claude Enterprise organization. She goes to Organization settings > Claude Ship, flips the switch under Review and clicks "Turn on," expecting to be sent to GitHub. The feature simply turns on, no window appears, and she suspects she skipped a step.

She didn't. When Code Review for Claude Code turns on right away and no other window opens, the organization has already linked the Claude GitHub App or added repositories. To include more repositories, Ingrid clicks "Add" above the repositories table. She then picks a trigger for each one with the Review Behavior dropdown, which decides when Claude reviews that repository's pull requests. Code Review is offered on Team and Enterprise plans and isn't available for organizations with zero data retention enabled.